Connect all and Disconnect are actions on a GitHub installation in Claude Tag admin settings. The Claude Code 2.1.269 release of September 11, 2026 placed a confirmation dialog ahead of both. The reason given for the extra step was to guard against changes that affect the whole organization being made by accident.